**Q: Our team cares most about how the device gets used at study sites. What will the clinical-trial-protocol skill say about procedures and staff training?**

For devices, Section 6.1 of the clinical-trial-protocol skill in Anthropic's anthropics/healthcare repository states the intended use and then summarizes the Instructions for Use (IFU). The IFU summary has five parts. It begins with patient selection, which covers indications, contraindications, and warnings and precautions. The remaining parts are pre-procedure requirements, procedure steps, post-procedure care, and device settings or parameters.

Training gets its own block. That block sets out investigator training requirements, site staff training and certification requirements, and it adds proctoring requirements if they apply to the device.